# Worked example: getting Claude Code GitHub Actions running on Microsoft Foundry

Priya maintains a repository whose team has a Claude model deployment in Microsoft Foundry. She installs the official Claude GitHub App, so her workflow needs neither a token-generation step nor a `github_token` line. Her final two steps, with the resource name shown as a placeholder, are:

```yaml
- name: Authenticate to Azure
  uses: azure/login@v2
  with:
    client-id: ${{ secrets.AZURE_CLIENT_ID }}
    tenant-id: ${{ secrets.AZURE_TENANT_ID }}
    subscription-id: ${{ secrets.AZURE_SUBSCRIPTION_ID }}

- uses: anthropics/claude-code-action@v1
  with:
    use_foundry: "true"
    claude_args: '--model claude-sonnet-5'
  env:
    ANTHROPIC_FOUNDRY_RESOURCE: your-resource-name
```

**First attempt.** The way to test a cloud-provider setup is to write `@claude` in a comment on an issue or pull request and then follow the run from the repository's Actions tab. Priya comments on an open issue and sees the run fail with an authentication error.

**Diagnosis.** The `azure/login` step signs in with the workflow's OpenID Connect (OIDC) token, which the cloud-side trust configuration has to accept. One check after such an error is that the repository condition in that trust configuration is an exact match for the repository. Priya finds that she mistyped the repository's name there and corrects it.

**Second attempt.** She posts another `@claude` comment, opens the Actions tab again, and watches the run complete.

**A later, different problem.** A teammate reports that a mention did not start the workflow. Priya leaves the Azure settings alone, because trigger and CI problems act no differently on Foundry than they do when the action calls the Claude API. She turns to the troubleshooting section of the main Claude Code GitHub Actions page and to the `anthropics/claude-code-action` FAQ.